**Decision guide: which `version` value should an Agent Skill use?**

Each Agent Skill listed in the `container` parameter of a Claude Messages API request can carry a `version`. The values available depend on who maintains the Skill.

**You use a pre-built Anthropic Skill.** Its versions are dates, such as `20251013`. Anthropic releases a new version whenever it makes updates, so name an exact date if you want stable behavior.

**You use a custom Skill and want a fixed snapshot.** Custom versions have IDs that the API generates, for example `skver_01AbCdEfGhIjKlMnOpQrStUv`. Put that ID in the request. Pinning is the advised choice for production.

**You use a custom Skill and are still iterating.** The value `"latest"` always resolves to the most recent version, which suits development.

This Python `container` value pins a custom Skill:

```python
container = {
    "skills": [
        {
            "type": "custom",
            "skill_id": "skill_01AbCdEfGhIjKlMnOpQrStUv",
            "version": "skver_01AbCdEfGhIjKlMnOpQrStUv",
        }
    ]
}
```

**You need to change a custom Skill's files.** Create a new version and send every file, including those you did not touch. Versions are full snapshots, so nothing omitted is inherited from the earlier one.

**You want the Skill gone.** Delete it, and bear in mind that every version is removed along with it, including any version ID that your requests pin. In the Python SDK the call is:

```python
import anthropic

client = anthropic.Anthropic()
client.skills.delete(skill_id="skill_01AbCdEfGhIjKlMnOpQrStUv")
```

Deleting is therefore the wrong first step for an update. Adding a version keeps the same `skill_id` and gives you a new ID to pin when you are ready.